Omar sells phone cases, and many of his listings never say which models they fit. He asks whether Claude could just fill in the likely answers while it rewrites the copy.

The catalog refresh in the `seo-ai-visibility` skill of Anthropic's Small Business plugin says no. Claude is told never to invent product facts. Dimensions, materials, compatibility, certifications and country of origin must come from the existing product data or from the owner.

When such a fact is missing, Claude writes around it and flags the gap instead of guessing. The skill's example of a flag is "compatibility list needed for 14 products." The stated reason is practical: a wrong compatibility claim generates returns. For Omar, the rewritten listings would leave out the unknown models, and he would be told that those details need to come from him.